**Q: I found a Claude Code plugin on GitHub with its own eval suite. Can I run `claude plugin eval` on it just to see how it scores?**

Only if you would be willing to run that plugin yourself. The `claude plugin eval` command (Claude Code v2.1.269 or later) tests a plugin against its suite of cases, and to do that it loads the plugin's skills, hooks, and agents and runs the suite on your own machine, as you. Pointing the command at a plugin is the same trust decision as loading that plugin with `claude --plugin-dir`. If you wouldn't load the downloaded plugin that way, don't evaluate it either. Keep `claude plugin eval` for plugins you trust.